# How to finish a GitLab webhook by hand for organization plugin sync

Organization sync on claude.ai distributes an organization's plugins from a Git repository added in **Organization settings**. For a GitLab project, it reads the repository with the access token stored in the organization's GitLab configuration, a feature in public beta. Automatic sync depends on a webhook in the GitLab project. When the access token lacks permission to create that webhook, you add it yourself.

1. **Keep the dialog open.** Claude shows **Finish webhook setup in GitLab**, which contains a webhook URL and a token. The token is displayed a single time, so copy it into GitLab before you close the dialog.
2. **Open the project's webhook settings.** In the GitLab project, go to **Settings > Webhooks** and add a webhook with the URL from the dialog.
3. **Put the token in the field the dialog names.** There are two possibilities:
   - If the dialog names **Secret token**, paste Claude's token into GitLab's **Secret token** field.
   - If the dialog names **Signing token**, select **Generate signing token** in GitLab first. Then replace the value GitLab generated with the token from Claude.
4. **Turn on Push events.** This is the setting the webhook needs in GitLab.
5. **Save the webhook.**

From then on, the plugin marketplace syncs whenever someone pushes to the project's default branch. With **Sync automatically** on, pushes to other branches don't start a sync.

The **Signing token** case is the one to watch. GitLab's generated value is not the one to keep; the field must end up holding the token that Claude gave you.